**Design note: adopting Claude Sonnet 5.6 for a data-analysis assistant**

Our team is building a chat assistant on the Claude API with `claude-sonnet-5-6`. Data analysis is among the typical uses of Claude Sonnet 5.6. This note records three decisions.

**Conversation history.** The first sketch let users revise an old question in place, with the app resending the altered conversation. Claude Sonnet 5.6 always runs with adaptive thinking, in which the model decides how much to think, and our app sends the resulting thinking blocks back in later requests. Under that condition, an edit to an earlier turn can bring back a 400 error. The edit-in-place feature is on hold until we have worked through Anthropic's explanation of preserved thinking, the topic that covers this behavior.

**Prompt reference.** A product manager asked what instructions Claude Sonnet 5.6 runs with on claude.ai. We do not need to guess. The system prompt used by Claude Sonnet 5.6 on claude.ai and the Claude apps is public, in the release notes for system prompts. We will read it as background while drafting our own prompt.

**Safety background.** Engineers who want to know how Anthropic tested the model should open the Claude Sonnet 5.6 system card. That document describes the model's safety evaluations along with the decisions made about deploying it, and we will link it from the project wiki.

The launch checklist also gains one line: review our requests for settings that can return a 400 error on Claude Sonnet 5.6, using the migration guide's "Request requirements."